Owners decide by default what runs in Claude for Small Business, and when. Letting a workflow run on its own is a separate decision for each workflow, taken once the owner is comfortable with it, and it can be reversed at any time. Until an owner makes that decision, Claude only drafts and stages the work and holds it for an OK. Anthropic calls this starting state approval mode, and every workflow begins in it.